**Q: On a Canva Teams account, who actually puts the photos into the designs in the canva-creator walkthrough, Claude or the shop owner?**

The owner does. Stage 2 of the worked example for the canva-creator skill, in Anthropic's small-business plugin, follows the Canva Pro/Teams path. Claude first lists matching templates from the owner's Canva library (three square-post templates in this case) and asks which to use; the owner picks "Boutique Square - Cream". Claude then creates design shells, which are designs still awaiting their product photos and text, and provides links to them. The owner fills those in within Canva and returns the design IDs. Claude exports PNG previews, reported in lines like this one, and the owner approves them:

```
✓ Jun 2 feed post    → https://canva.com/export/abc123.png
```